**Q: Commands to get the Claude Cookbook's Claude Agent SDK research agent onto Fly?**

Three commands deploy it on Fly Machines, using the same `hosting/Dockerfile` that the "Hosting your agent" notebook uses to package the Python agent for Docker, Modal and Kubernetes:

```bash
fly launch --dockerfile hosting/Dockerfile --no-deploy # run from claude_agent_sdk/
fly volumes create data --size 1
fly deploy
```

Run the launch command from the `claude_agent_sdk/` directory. The second command creates a volume named `data`, and the third deploys. The deployment exposes port 8000 and gives you a URL. Sessions persist only with storage mounted at `/data`, so make sure something is mounted there.